Noor, a platform engineer, wants a small Rust command that changes which plugins a team's setup has. She sketched it as "add one by ID, remove one by ID", and no method matches the sketch.

For Claude Tag bundles, a beta organization resource, the Anthropic Rust SDK exposes plugins through `client.beta().organization().claude_tag().bundles().plugins()`. Only two methods exist there. `retrieve(PluginRetrieveParams)` sends a `GET` and `update(PluginUpdateParams)` sends a `POST`, both to `/v1/organizations/claude_tag/bundles/{bundle_id}/plugins`. Each returns `BetaClaudeTagBundlePlugins`.

The path names the bundle and stops at `plugins`; it carries no individual plugin ID. Noor's command therefore reads with `retrieve` and makes changes with `update`, addressing the bundle's plugins at that single path.

```rust
// params is a PluginUpdateParams
let plugins = client
    .beta()
    .organization()
    .claude_tag()
    .bundles()
    .plugins()
    .update(params)
    .await;
```